Membership in many identity provider groups can break a developer's Claude apps gateway session even though sign-in succeeds. The gateway's session token lists those groups, and each request carries the token in its `Authorization` header, so the headers can grow larger than the gateway accepts. The visible symptom is that all requests from that session fail with a `431` error.